A Claude Code plugin author who wants to see a manifest with all features configured needs an example containing twelve fields: `name`, `version`, `description`, `author`, `homepage`, `repository`, `license` and `keywords`, plus the four component path fields `commands`, `agents`, `hooks` and `mcpServers`. The manifest is the file `.claude-plugin/plugin.json`. All twelve fields are combined in a made-up plugin named "enterprise-devops", which is the "Complete Plugin" sample in `manifest-reference.md`. That document belongs to the plugin-structure skill of the plugin-dev plugin, in the GitHub repository anthropics/claude-plugins-official.